**Q: I typed my own value into a tag on a Claude chat. If I delete the chat afterward, the value disappears too, doesn't it?**

It doesn't. On Claude Enterprise, when a spend-tracking tag is set to allow any value, you can type one of your own on web and desktop while tagging a chat. Admins in your organization can see what you typed. The value stays even if you remove the tag from the chat, and it also stays if the chat is deleted.

Because neither action clears it, don't include sensitive information in a typed value. A code such as `CC-1042` is the kind of thing the field is meant for.